After every session, the developer of a beekeeping supplier's advice agent compares the shared hive-care notes with a backup to be sure that nothing was rewritten. The agent only needs to look things up.

Claude Managed Agents (beta) has an access mode for this. The notes go in a memory store, which your worker downloads into the self-hosted sandbox as a directory under `/mnt/memory/`. Attach that store to the session with `access: "read_only"`. The agent's `write` and `edit` tools then refuse to change files in that directory, and the worker never uploads anything from it, so the store keeps its content.

The sandbox copy has less protection. `bash`, or a custom tool or MCP server that you serve from the sandbox, can still alter those files locally. Such changes never reach the store.